**Quick one: `plugin_limit_exceeded`, Claude Tag API. What's the number, and do duplicate IDs count toward it?**

The number is 200, counted in distinct IDs. The Claude Tag API (beta, Claude Enterprise organizations only) returns this code when a request adds a plugin to a Bundle and its `plugin_ids` holds more than 200 distinct entries:

```text
plugin_ids: must hold at most 200 distinct entries when it adds one
```

Cut the list to 200 or fewer and send it again. Like `plugin_not_available`, the other plugin error, it has status `400` and comes from a request that adds a plugin to a Bundle.